**Still on `web_fetch_20250910`. Do I have to upgrade to control which parts of the conversation fetchable links may come from?**

No upgrade is needed. The optional `url_sources` parameter on the Claude API's web fetch tool works with `web_fetch_20250910`, `web_fetch_20260209`, `web_fetch_20260309`, and `web_fetch_20260318`.

With it you can turn off any of the three allowed URL sources, or limit tool results to certain tools. There is one key per source:

* `user_input` covers URLs in user messages.
* `client_tool_results` covers URLs in client-side tool results.
* `server_tool_results` covers URLs from previous web search or web fetch results.

Every key defaults to `{"type": "all"}`, so list only those you want to change. This definition turns off search and fetch results as a source:

```json
{
  "type": "web_fetch_20250910",
  "name": "web_fetch",
  "url_sources": {
    "server_tool_results": { "type": "none" }
  }
}
```